**Removing a smart report from a Claude Enterprise organization**

An admin who wants a report gone starts by archiving it: in Analytics > Smart reports, the three-dot menu for that report offers "Archive." Next, the admin turns on the "Show archived" toggle, located at the top of the page, and returns to the same report's three-dot menu. Selecting "Delete" there and then clicking "Delete report" completes the removal of the smart report.